**Timeline of a single edit: copy, replace, check**

Follow one `str_replace` request from Claude's text editor tool (`str_replace_based_edit_tool`, type `text_editor_20250728` on Claude 4 and later models) through a Python application that runs the tool. The target is `primes.py`.

**Before the edit.** The application takes a copy.

```python
def backup_file(file_path, backup_dir):
    # Keep backup_dir outside the directories that Claude can edit
    backup_name = f"{uuid.uuid4()}-{os.path.basename(file_path)}"
    if os.path.exists(file_path):
        return shutil.copy(file_path, os.path.join(backup_dir, backup_name))
    return None
```

The copy's name is a UUID, a hyphen and `primes.py`. A missing file yields `None`.

**During the edit.** A count decides whether anything is written.

```python
def safe_replace(file_path, old_text, new_text):
    with open(file_path, "r", encoding="utf-8") as f:
        content = f.read()
    count = content.count(old_text)
    if count == 0:
        return "Error: No match found"
    elif count > 1:
        return f"Error: Found {count} matches"
    else:
        new_content = content.replace(old_text, new_text)
        with open(file_path, "w", encoding="utf-8", errors="replace") as f:
            f.write(new_content)
        return "Successfully replaced text"
```

Zero matches and multiple matches both return early with an error string. On the write, `errors="replace"` puts `?` where invalid Unicode would be, because an error at that moment would leave `primes.py` empty.

**After the edit.** Changes should be verified by running tests or by checking that the code still works as expected. A syntax check is one such step.

```python
def verify_changes(file_path):
    try:
        if file_path.endswith(".py"):
            with open(file_path, "rb") as f:
                ast.parse(f.read(), file_path)
            return "Syntax check passed"
        return "No checks defined for this file type"
    except (OSError, SyntaxError, ValueError) as e:
        return f"Verification failed: {e}"
```

If `primes.py` parses, the function returns "Syntax check passed". If it doesn't, the function returns "Verification failed:" followed by the exception, and the earlier copy is available for recovery.